**Reading past the first batch of organizations**

When a parent organization has more organizations than one response holds, the Claude API's Compliance API delivers them over several requests. Suppose a response to `GET /v1/compliance/organizations` ends like this:

```json
{
  "has_more": true,
  "next_page": "cGFnZV90b2tlbl9leGFtcGxlXzE3MzQ1Njc4OTA="
}
```

More records remain, and the string in `next_page` is the token that retrieves them. The client repeats the request with that token as the `page` query parameter, and uses `limit` to set the maximum results per request.